A special education co-teacher is looking over a subtraction lesson and considers removing its trickiest problem type from the version for students who are behind. It seems kind, but she asks whether those students would still be learning what the rest of the class learns.

Rule R2, standard scope preservation, in the math reference of Anthropic's `k12-lesson-differentiation` skill tells Claude to keep that problem type in. Every level addresses the original standard, and every element of the standard stays in play across all levels, including the hard cases. The reference's reasoning is that the hardest case "is exactly what below-level students most need to encounter with scaffolds, not the case to drop." It also says that reducing the standard's cognitive scope for below-level students is not differentiation. Under R2, the hard case remains on her students' worksheet and comes with scaffolds.